**Worked example: who is `user_01WxYzAbCdEfGhJkMnPqRsTu`?**

A developer comes across the identifier `user_01WxYzAbCdEfGhJkMnPqRsTu` and wants to know which colleague it refers to. The Claude API answers this through its beta Get User endpoint, `GET /v1/organizations/users/{user_id}`, which takes a user ID and retrieves that one member of the organization.

With the identifier saved in `USER_ID` and an API key in `ANTHROPIC_API_KEY`, the developer sends:

```bash
curl https://api.anthropic.com/v1/organizations/users/$USER_ID \
    -H 'anthropic-version: 2026-10-21' \
    -H "Authorization: Bearer $ANTHROPIC_API_KEY"
```

The response has status 200 and this JSON body:

```json
{
  "id": "user_01WxYzAbCdEfGhJkMnPqRsTu",
  "added_at": "2024-10-30T23:58:27.427722Z",
  "email": "user@example.com",
  "name": "Jane Doe",
  "role": "admin",
  "type": "user"
}
```

Six fields appear: `id`, `added_at`, `email`, `name`, `role` and `type`. Two of them settle the original question at once, since `name` is "Jane Doe" and `email` is "user@example.com".

The other four add context. In `id`, the developer sees the same identifier that went into the URL, beginning with the `user_` prefix. The `type` field holds the string `"user"`. For this member `role` is `"admin"`; that is the value in this example and should not be assumed for other people. Finally, `added_at` is a timestamp string, `2024-10-30T23:58:27.427722Z`, which gives a date of October 30, 2024 and a time with fractional seconds.

The developer can now report that the identifier belongs to Jane Doe, whose role in the organization is `admin`.